**Questions to ask before installing Learning Output Style**

Learning Output Style is a Claude Code plugin that has the user write some of the code in a session. The answers below rest on its claude.com marketplace listing.

**Do you want practice writing code yourself?**
The plugin is aimed at that goal. Its listing says, "You'll develop hands-on skills by implementing business logic, error handling strategies, and architectural decisions yourself."

**Will you be asked to write routine code too?**
The plugin is described as telling two categories apart. Configuration, CRUD (create, read, update, delete) operations and obvious implementations count as boilerplate, which Claude should handle directly. Algorithm choices, design patterns and data structures count as code worth writing yourself. A developer who wants practice choosing data structures is looking at the category that goes to the user, while one who wants practice with configuration is looking at the category that goes to Claude.

**Do you want explanations along the way?**
Educational insights are part of the plugin. During coding sessions it gives brief explanations on three subjects: patterns in the codebase, design decisions and approaches to implementation. They are formatted in distinct insight blocks.

**How many installs has it had?**
The figure shown on the claude.com marketplace listing was 42,241 installs.